**Worked example: what the `warn-console-log` pattern matches**

The hookify plugin, published in the anthropics/claude-plugins-official repository on GitHub, uses regex (regular expression) pattern matching to decide when a rule applies. Its example rule `warn-console-log`, found at `plugins/hookify/examples/console-log-warning.local.md`, is a short case to study. The rule exists to warn when someone is adding a `console.log` statement.

Its settings are written as YAML frontmatter, the key-value block at the head of the markdown file:

```yaml
name: warn-console-log
enabled: true
event: file
pattern: console\.log\(
action: warn
```

Four of these five lines are plain values: the name `warn-console-log`, `enabled: true`, `event: file` and `action: warn`. The remaining line, `pattern`, holds the regular expression.

Step one is to split the pattern `console\.log\(` into its pieces: `console`, then `\.`, then `log`, then `\(`.

Step two is to read the backslashes. A dot and an opening parenthesis both carry special meanings in a regular expression, so the rule escapes each of them with a backslash. The piece `\.` stands for an actual dot, and `\(` stands for an actual opening parenthesis.

Step three is to put the pieces back together. The pattern matches the literal text `console.log(`, with the dot between the two words and the parenthesis directly after `log`. Text in which `console.log` is not immediately followed by an opening parenthesis does not contain that sequence, so this pattern does not match it.